**Is there a Claude plugin that can check my Google Tag Manager setup, and will it try to sell me something?**

Yes, there is one, and it may include some promotion. The plugin is called Google Tag Manager - Automations.app, and it is listed in the Claude marketplace on claude.com. According to its listing, it audits Google Tag Manager containers and troubleshoots tags, triggers, GA4 events, ecommerce measurement, consent, single-page apps and server-side tagging.

On the selling question, the listing states: "Results may end with optional vendor promotion for Automations.app services." An audit or troubleshooting answer from the plugin can therefore close with a mention of services that Automations.app offers, which the listing describes as optional.